`event.StopReason.Type`, read from an `anthropic.BetaManagedAgentsSessionStatusIdleEvent`, is the value that a Go loop tailing a Claude Managed Agents session uses to choose between continuing and stopping. With `"requires_action"` the loop keeps streaming, and each paused tool call is answered at its own event. With any other value, a labelled break leaves the `for` loop marked `tail:`.

```go
case anthropic.BetaManagedAgentsSessionStatusIdleEvent:
    if event.StopReason.Type != "requires_action" {
        break tail
    }
```